**dd-checklist: Financial Due Diligence**

For the financial workstream, Anthropic's dd-checklist skill (private-equity plugin, anthropics/financial-services repository) lists seven items. Quality of earnings, or QoE, covers revenue and EBITDA adjustments. Working capital analysis compares normalized with actual figures. The list continues with debt and debt-like items, capital expenditure split into maintenance and growth, tax structure and exposure, and audit history and accounting policies. The last item is pro forma adjustments, namely run-rate and synergies.